**Corrupted PDF. Does the PDF skill in claude-agent-sdk-demos fix it with pypdf?**

No. For a corrupted file, the troubleshooting advice in the PDF skill's REFERENCE.md, part of the research-agent demo in anthropics/claude-agent-sdk-demos, turns to qpdf, a command-line tool, rather than a Python library. Under the comment "Use qpdf to repair" it lists two shell commands, first one with the `--check` flag and then one with the `--replace-input` flag, both run against the damaged file:

```bash
qpdf --check corrupted.pdf
qpdf --replace-input corrupted.pdf
```

In the same troubleshooting advice, pypdf is the tool for a different problem, password-protected PDFs.